**"New page" or "page updated"? Announcing a published report**

Every Friday, an agent that Mei wrote for her analytics group with the TypeScript Agent SDK publishes a page of weekly numbers. Her chat bot then announces "new report!" even when the agent only redeployed last week's page, and she finds the link by scanning Claude's reply text.

The result of the `Artifact` tool's publish action holds what she needs. `ArtifactOutput` returns `url`, the address of the published page, and `path`, the local path that was published. The optional `updated` field is true when the publish redeployed an artifact that already existed. Any publish-time advisories arrive in `warnings`, an optional array of strings.

```typescript
function announce(out: ArtifactOutput) {
  if (!("url" in out)) return; // a list result, not a publish
  console.log(out.updated ? "Updated:" : "Published:", out.url, "from", out.path);
  for (const w of out.warnings ?? []) console.warn(w);
}
```